A shell script that posts to `https://api.anthropic.com/v1/messages` with cURL has no SDK package to upgrade, so it states the Claude API version in the request itself. To move such a script from `2023-06-01` to `2026-10-21`, change the date carried by one header, `anthropic-version`. The request below asks `claude-opus-5-6` for a reply of up to 1024 tokens on the new version:

```bash
curl https://api.anthropic.com/v1/messages \
  -H "x-api-key: $ANTHROPIC_API_KEY" \
  -H "anthropic-version: 2026-10-21" \
  -H "content-type: application/json" \
  -d '{"model": "claude-opus-5-6", "max_tokens": 1024, "messages": [{"role": "user", "content": "Hello, Claude"}]}'
```